**Skills missing from a sandbox that you host**

When skills fail to show up in your own container, check that both a `client` and a `session_id` were available for the download, since it needs the pair. Claude Managed Agents (beta) downloads skills automatically only in `cloud` environments. For `self_hosted` environments the download happens on your side, with `{workdir}/skills/` as the destination, and it is carried out by the SDK's `EnvironmentWorker` / `AgentToolContext`.